Dragging the cursor between two points is a single action in the Claude Messages API computer toolset: the click and drag runs from `start_coordinate` to `coordinate`, and the action is named `left_click_drag`. Pressing and releasing the left mouse button also exist as separate steps. Pressing and holding it where the cursor currently sits is `left_mouse_down`, and letting it go is `left_mouse_up`.